### Handling `case "ask":` for a custom tool

An `evaluated_permission` of `"ask"` on an `agent.custom_tool_use` event makes a Claude Managed Agents client obtain a decision and report it with `user.tool_confirmation` first. The tool runs, and `user.custom_tool_result` follows, only after an approval. `approved_by_user` and `call_tool` below are Python functions that you supply:

```python
case "ask":
    approved = approved_by_user(event.name, event.input)
    client.beta.sessions.events.send(session.id, events=[{
        "type": "user.tool_confirmation",
        "tool_use_id": event.id,
        "result": "allow" if approved else "deny",
    }])
    if approved:
        client.beta.sessions.events.send(session.id, events=[{
            "type": "user.custom_tool_result",
            "custom_tool_use_id": event.id,
            "content": [{"type": "text", "text": call_tool(event.name, event.input)}],
        }])
```